To name Claude Opus 5, Claude Sonnet 5 or Claude Opus 4.7 on Amazon Bedrock, write `anthropic.` ahead of the dateless ID: `anthropic.claude-opus-5`, `anthropic.claude-sonnet-5` and `anthropic.claude-opus-4-7`. The general pattern, `anthropic.claude-{name}-{major}[-{minor}]`, yields the base model ID. Two cautions apply. Claude Opus 4.6 keeps a trailing `-v1` (`anthropic.claude-opus-4-6-v1`), and requests to `bedrock-runtime` pass an inference profile ID, which is the base ID with a prefix like `us.` or `global.` in front.